**AWS client in several languages: who changes header?**

*I thought the bearer change was only for the plain Anthropic client. We run the AWS flavor in Go, C#, and Java. Are we exempt?*

Go and C# are affected, while Java has nothing to switch. With Claude API version `2026-10-21`, these Anthropic AWS clients send their API key setting and `ANTHROPIC_AWS_API_KEY` as `Authorization: Bearer <key>` rather than `X-Api-Key`:

- Python: `AnthropicAWS`
- TypeScript: `@anthropic-ai/aws-sdk`
- C#: `AwsClientOptions`, in the `Anthropic.Aws` release that depends on v13 of `Anthropic`
- Go: `aws.ClientConfig`
- PHP: `Anthropic\Aws\Client`
- Ruby: `Anthropic::AWSClient`

In Java, `apiKey` on the `AwsBackend` builder was a bearer token already. A proxy in front of your Go and C# services that reads `X-Api-Key` should read `Authorization` instead.